A community radio station has three helpers: `claude-haiku-5-5` writes weather links, `claude-sonnet-5` writes interview questions and `claude-opus-4-6` writes feature scripts. Its volunteer developer is building a lookup table of which models may guide each one.

The Claude API advisor tool (beta `advisor-tool-2026-03-01`) calls the request's `model` the executor and the tool's `model` the advisor. `claude-sonnet-5` and `claude-haiku-5-5` executors accept 15 advisors, and a `claude-opus-4-6` executor accepts the same 15 plus itself. In Python:

```python
SHARED = [
    "claude-mythos-5-2", "claude-mythos-5-1", "claude-mythos-5",
    "claude-fable-5-2", "claude-fable-5-1", "claude-fable-5",
    "claude-opus-5-6", "claude-opus-5-5", "claude-opus-5",
    "claude-opus-4-8", "claude-opus-4-7",
    "claude-sonnet-5-6", "claude-sonnet-5-5", "claude-sonnet-5",
    "claude-haiku-5-5",
]
VALID_ADVISORS = {
    "claude-sonnet-5": SHARED,
    "claude-haiku-5-5": SHARED,
    "claude-opus-4-6": SHARED + ["claude-opus-4-6"],
}
```

Among these three executors, only the scriptwriter can take `claude-opus-4-6` as its advisor. A pairing outside the table fails with `400 invalid_request_error`.